Three API requests can all draw on a single budget. The first carries a user message with no tool results, and the next two return tool results for calls that Claude made while responding to it. All of that work answers one message, so it forms one agentic turn, also known as an agentic loop. This turn, however many requests it spans, is what the Claude API's task budgets feature (beta header `task-budgets-2026-03-13`) covers with its advisory token total.